**A repository can't choose auto mode for itself**

Diego wants fewer approval prompts during long refactoring sessions, so he set `defaultMode` to `auto` in his repository's `.claude/settings.json`. Nothing changed.

Claude Code self-hosted environments (public beta on Team and Enterprise plans) honor a `defaultMode` of `auto` only from the image-wide or user-level settings file, so a checked-out repository can't grant itself auto mode. In that mode, a classifier model reviews actions before they run.

The decision belongs to whoever operates the runner, the process that executes the sessions. The operator can set the value in the runner image's `~/.claude/settings.json`, the user-level baseline, or pin it from a wrapper script until a client such as claude.ai/code sets a mode:

```bash
#!/bin/bash
exec "$CLAUDE_RUNNER_CLAUDE_BIN" "$@" --permission-mode auto
```

Auto mode should be pinned only where session containers are hardened and run with default-deny network egress.